**Why `ant` output loses or keeps its color**

Piping or redirecting a Claude API response from the `ant` CLI yields uncolored text by default, because the CLI colors standard output only for a terminal. Two environment variables also play a part. A `NO_COLOR` setting gives way to a command-line choice, while a `FORCE_COLOR` setting does not. That choice is made with `--color` to switch color on or `--no-color` to switch it off.